"Generated without the Learning Commons KG. Prerequisite grounding and misconceptions reflect general best practice." A teacher who finds this footer on a math teacher plan knows that the Learning Commons Knowledge Graph, the connector that supplies academic standards to Claude, was not connected when the plan was made. In that situation Claude is instructed to continue from best knowledge and append the note. The wording comes from the Mathematics instructions of the `k12-lesson-differentiation` skill in the GitHub repository anthropics/k12-teacher-skills.